Is there a setting that enables per-agent threads in a Claude Managed Agents multiagent session? There is nothing to switch on, because session threads are always on in Managed Agents. Choosing a different model doesn't take them out of beta, since they are in beta on every model. One beta header is required to use them: `managed-agents-2026-04-01`.